To have an audit script run after `Edit` and `Write` tool calls throughout an organization, an Owner on Claude for Teams or Claude for Enterprise saves this JSON as the Claude Code server-managed settings:

```json
{
  "hooks": {
    "PostToolUse": [
      {
        "matcher": "Edit|Write",
        "hooks": [
          { "type": "command", "command": "/usr/local/bin/audit-edit.sh" }
        ]
      }
    ]
  }
}
```

No new syntax is involved, since the format is the one that `settings.json` uses. A shell command is being executed, which is why user approval comes first whenever Claude Code requests it. The mechanism is a hook on the `PostToolUse` event.